The Collaborate mode guide in the Zoom plugin's `zoom-apps-sdk` skill describes three state synchronization patterns for Zoom Apps, meaning three ways to keep every participant's copy of the app state in step. Pattern 1 is server relay with Socket.io. Pattern 2 is SDK message passing with `connect()` and `postMessage()`. Pattern 3 is a CRDT approach with Y.js, which gives conflict-free resolution of edits.